Sixty seconds is how long the per-session runner waits before exiting in the Cloudflare Worker sandbox demo of anthropics/claude-quickstarts. The countdown begins on `session.status_idle` with `stop_reason: end_turn`, and every other kind of event resets it. The demo does not set this behavior itself; it keeps the SDK's default idle policy.